**Must Python jobs be rewritten for Bash?**

*The newer code execution tool talks about Bash everywhere. My nightly job on `code_execution_20250522` has Claude crunch numbers in Python. Do I need to redo it as shell scripts?*

No rewrite is needed. Under the current versions of Claude's code execution tool (`code_execution_20250825` or later), all existing Python code execution works exactly as before, and Python-only workflows require no changes. Bash commands and file operations widen what the sandbox can do. The exception is on your side of the call: if the job inspects response blocks in code, review it, since `code_execution_result` is no longer sent and `bash_code_execution_result` and `text_editor_code_execution_*_result` arrive in its place.